**Q: So when an employee asks Claude "Can I trade this?", Claude is the one approving or denying the trade?**

No. In the trade pre-clearance workflow in Anthropic's guide "The AI investment firm", the decision belongs to the firm's pre-clearance system. Employees put the question "Can I trade this?" to Claude, but it is the pre-clearance system that checks the restricted list and the holding-period rules and decides. Claude has two jobs in the exchange: it relays the outcome to the employee, and it logs the exchange. The employee talks to Claude, while the approval or denial comes from the firm's own system.